Getting the right guidance while building a Claude Code plugin can be as simple as asking a question. A developer might ask "what's the best plugin structure?", "how do I set up an MCP server?" or "how do I create a PreToolUse hook?", and the relevant skill loads automatically. This is how skills are invoked by question in plugin-dev, the Plugin Developer Toolkit from the claude.com plugin marketplace.